**Where a new Claude Platform developer begins**

Someone who is new to building Claude into a product and wants to know which course to take first has three recommended options. Claude Platform 101 starts at the first API call, Building with the Claude API spans the full range of API work, and Introduction to Model Context Protocol teaches building MCP servers and clients. Together they form the "Start here" list on Claude Academy's Claude Platform page, whose address is academy.claude.com/products/platform.